Strict tool use (`strict: true` on a Claude API tool) returns its validated arguments in tool use blocks, the entries of the response content whose `type` is `tool_use`. In the Python SDK they are read from `response.content[x].input`. A call to a `get_weather` tool produces a block such as this one:

```json
{
  "type": "tool_use",
  "name": "get_weather",
  "input": {
    "location": "San Francisco, CA"
  }
}
```